**Q: I just inherited a module nobody on my team remembers writing. Can Claude Code help me make sense of it before I touch anything, and what do I ask?**

It can. For understanding code, the Claude Code communications kit that Anthropic publishes for rollouts suggests this prompt:

```
walk me through how [module] works, then tell me where the entry point is
```

Put the name of your inherited module in place of `[module]`, for example "walk me through how the auth module works, then tell me where the entry point is." The request has two parts: an explanation of how the module operates, and a pointer to where it starts. Claude Code reads files inside your working directory without permission prompts.